`/output-style` works in two ways in Claude Code's non-interactive `-p` mode. Followed by a style name, in the form `/output-style <style>`, it switches the output style. Used alone, it lists the output styles. Both uses require Claude Code v2.1.269 or later.

```bash
claude -p "/output-style"
```